Forwarding a webhook payload to Claude means calling `mcp.notification()` on the server object, named `mcp`, that is connected to Claude Code. Whatever code receives the POST therefore has to be able to reach that object. For this reason a webhook channel, a research preview feature of Claude Code, keeps its HTTP listener and its MCP server in one process. Separate modules are fine in a bigger TypeScript project.